Producers at a community radio station can't say what makes a good show rundown, yet they all point to the same one from last spring. The developer automating rundowns needs written criteria for the agent's drafts.

That favorite rundown is a starting point. Outcomes in Claude Managed Agents (beta) require a rubric: Markdown criteria that a separate grader scores on each iteration of the agent's work. When no rubric exists, have Claude analyze a known-good artifact and turn that analysis into one.

Because the grader scores each criterion independently, the observations should become explicit, gradeable lines such as "every segment lists a start time and a duration." The result goes in the `rubric` field of `user.define_outcome`, either as `{"type": "text", "content": ...}` or as `{"type": "file", "file_id": ...}`. Uploading it once with `client.files.upload(...)` lets the station reuse it across sessions.